**Q: If I write `new UserMessageParam` in C#, will a list that expects `MessageParam` accept it, or do I need a cast? This is the Claude SDK, v13.**

No cast is needed. In v13 of the `Anthropic` package (API version `2026-10-21`), `MessageParam` is a union of `UserMessageParam`, `AssistantMessageParam`, and `SystemMessageParam`, and each class converts to the union implicitly. Name the class for the role and delete the `Role` assignment:

```csharp
// v12
Messages = [new() { Role = Role.User, Content = "Hello, Claude" }],

// v13
Messages = [new UserMessageParam { Content = "Hello, Claude" }],
```

The shorter `new UserMessageParam("Hello, Claude")` also works. The `Role` enums in `Anthropic.Models.Messages` and `Anthropic.Models.Beta.Messages` no longer exist, so remaining uses of `Role.User` won't compile.